**Q: Our product runs on Managed Agents. I assumed every Claude API surface could redeem the refusal retry token. Where do I pass it?**

There is nowhere to pass it, because fallback credit isn't offered for Managed Agents. The feature, which is in beta under `fallback-credit-2026-07-01`, exists only on the Messages API. There, a refusal can return a token in `stop_details`, and a retry on another model that includes it in `fallback_credit_token` is billed as if the conversation had started on that model.

For Managed Agents, deal with a refused turn by following Claude's refusals and fallback guidance. If part of your system also calls the Messages API directly, those Messages requests are the only ones where fallback credit can apply.